# How to sign in to your organization from the Claude add-in

These steps apply to members who use Claude for Microsoft 365 (the Claude add-in in Excel, PowerPoint, Word, or Outlook) in an organization whose admin has turned on add-in sign-in in the Enterprise Admin Console.

1. **Disconnect first if needed.** If the add-in is already connected, open "More options", select "Logout", then "Sign out" if asked. This permanently deletes your saved Outlook conversations, your writing style, and what Claude has learned about your writing.
2. **Start the login.** Select "Log in". The add-in shows a code and opens a browser page; if none opens, select "Continue in browser". Use your work email if asked to sign in. When the page shows the same code, select "Connect", and when it asks for a code, enter the add-in's code and select "Connect". If the codes differ, close the page and tell your admin. If asked for an organization, pick yours, which shows "Enterprise 3P" under its name.
3. **Check before authorizing.** Select "Authorize" only when "Authorizing for" names your organization. Otherwise select "Switch organization" and pick it. If you can't switch, select "Decline", log out of claude.ai in that browser, and repeat step 2 with your work Claude account.
4. **Finish in the add-in.** For a gateway, enter your admin's token; for Foundry, the API key; then select "Continue". For Vertex AI, enter the client ID and secret, select "Continue", sign in with your work Google account, select "Copy sign-in code", and paste the code into the add-in. For Bedrock, enter nothing, because the add-in uses your Microsoft work account.
5. **Repeat per app.** If another Office app asks you to log in, do steps 2 to 4 there.